**PUT or PATCH: comparing webinar updates in the Zoom Meetings API**

Webinar updates in the Zoom Meetings API do not all use one HTTP method. The inventory in `skills/rest-api/references/meetings.md`, part of the partner-built Zoom plugin in Anthropic's knowledge-work-plugins repository, shows the method for each. Every path in the table sits under `/webinars/{webinarId}`.

| What is updated | Method | Path | Operation ID |
|---|---|---|---|
| A poll | PUT | `/polls/{pollId}` | `webinarPollUpdate` |
| The survey | PATCH | `/survey` | `webinarSurveyUpdate` |
| A registrant's status | PUT | `/registrants/status` | `webinarRegistrantStatus` |
| Registration questions | PATCH | `/registrants/questions` | `webinarRegistrantQuestionUpdate` |
| The live stream | PATCH | `/livestream` | `webinarLiveStreamUpdate` |
| Live stream status | PATCH | `/livestream/status` | `webinarLiveStreamStatusUpdate` |
| A branding name tag | PATCH | `/branding/name_tags/{nameTagId}` | `updateWebinarBrandingNameTag` |
| Default virtual background | PATCH | `/branding/virtual_backgrounds` | `setWebinarBrandingVB` |

Polls and surveys differ only in the update method: both a single poll and the survey are fetched with GET and deleted with DELETE, but the poll takes PUT and the survey takes PATCH. Polls also have a collection path, `/polls`, where GET lists them (`webinarPolls`) and POST creates one (`webinarPollCreate`).

Two paths ending in `status` also disagree. A registrant's status is set with PUT, while the live stream's status is set with PATCH.

Several of these paths have a matching read. GET on `/registrants/questions` lists the questions (`webinarRegistrantsQuestionsGet`), GET on `/livestream` returns live stream details (`getWebinarLiveStreamDetails`), and GET on `/branding` returns the session branding (`getWebinarBranding`). Among the three branding elements, wallpaper has no update operation listed; `/branding/wallpaper` accepts POST to upload and DELETE to delete. Name tags are created and virtual backgrounds uploaded with POST, and both can be deleted with DELETE.